**A cleanup step that can't be undone**

An admin at a warehouse-inventory assistant is tidying the product's registration in the Claude Console. He sees an outdated billing permission and plans to switch it off for a day as an experiment, expecting to restore it if something breaks.

That plan has no way back. The product uses Linked billing, the beta Claude Platform feature in which customers pay for Claude usage through their own Claude organization. The outdated permission is the deprecated scope `org:billing_attribution`. Removing it on the OAuth app's **Permissions** tab is final: it can't be added back afterward.

The admin should check whether the product's authorization requests still ask for that scope. `auth.claude.com` refuses a pushed authorization request for a scope that the app doesn't have, with `invalid_scope`. A back end that still requested `org:billing_attribution` after the removal would therefore be asking for a scope that the app can't regain.